House style at an aquarium's software team favors `name = async () => {}` inside classes. One of its developers is now writing TypeScript that lets Claude enter feeding logs in a desktop husbandry program, and has started a keyboard handler called `type` in that style.

Two things need changing. In a subclass of `BetaAbstractComputerToolset20260801`, the computer toolset class that is in beta in the TypeScript SDK, tools are written as methods and not as arrow-function fields. Method names follow the tool names, such as `cursor_position`, `left_click` and `key`, with one exception: the `type` tool is spelled `type_`.

```typescript
protected override async type_(
  ctx: BetaToolsetCallContext,
  input: BetaComputerTypeInput
): Promise<void> {
  await this.display.type(input.text); // display is your desktop wrapper
}
```

The Python SDK keeps the plain name `type`. Implementing this tool also makes a `confirm` callback required, unless `configs` turns the tool off.